**The same sale counted twice (report-builder gotcha)**

The gotchas file for the report-builder skill in Anthropic's Small Business plugin points out that a Shopify order settled through Stripe and recorded in QuickBooks exists in three systems. Summing revenue across connected sources therefore inflates it, sometimes by double. The file's fix is to pick one system as the revenue source and say which in the report:

```
Revenue — USD 43,000 (source: QuickBooks; Shopify and Stripe used for
          fulfillment and fee detail only)
```